Receiving a Messages API response incrementally is possible on 5-series Claude models from five families. Mythos is covered by `claude-mythos-5`, `claude-mythos-5-1` and `claude-mythos-5-2`, and Fable by `claude-fable-5`, `claude-fable-5-1` and `claude-fable-5-2`. Sonnet streams on `claude-sonnet-5`, `claude-sonnet-5-5` and `claude-sonnet-5-6`, and Opus on `claude-opus-5`, `claude-opus-5-5` and `claude-opus-5-6`. The 5-series Haiku entry is `claude-haiku-5-5`. Streaming also works with `claude-mythos-preview`.